**If I give Amazon Bedrock Model Distillation some example prompts with responses, it builds more training data from them by itself, correct?**

Correct. According to Anthropic's December 3, 2024 announcement, Amazon Bedrock Model Distillation automatically applies different data synthesis methods. These range from generating similar prompts to creating new high-quality responses based on the customer's example prompt-response pairs. In the Claude setup announced that day in preview, the synthetic training data is generated from Claude 3.5 Sonnet, the "teacher" model, and is used to train Claude 3 Haiku, the "student" model.